**Adapting the standard MCP tunnel commands to an Argo CD install named `sales-tunnel`**

Suppose a team deploys its Claude Enterprise MCP tunnel with Argo CD under the install name `sales-tunnel`, and after a configuration change the new pods don't become Ready. The standard troubleshooting commands are written for Helm with `values.yaml` and the name `mcp-tunnel`, so the team makes three adjustments.

**Version first.** The tunnel's page in claude.ai shows a **Beta** badge, which marks a research preview tunnel (so does **Beta token**, or a missing **Connect tokens** section). The troubleshooting steps cover such a tunnel only on release 3.0.0 or later. The team confirms that its release qualifies. On anything earlier, it would follow the upgrade from research preview or contact its Anthropic account team.

**Tool second.** Argo CD installs, like installs made with `kubectl apply` or Kustomize, follow the Helm instructions wherever the tool has no instructions of its own.

**Name third.** `sales-tunnel` replaces `mcp-tunnel` in every step and command, unless a step says otherwise. To test the connection, the team runs the tunnel client's `doctor` command on a pod that isn't Ready:

```bash
kubectl -n sales-tunnel exec <pod> -c tunnel-client -- \
  /tunnel-client doctor --config /etc/tunnel-client/config/tunnel-client-config.yaml
```

That command suits a pod whose status is `Running`, and the team fixes whichever check fails. A pod in any other status is handled as a stalled rollout, diagnosed from the new pod's status. When the status has no specific fix, the fallback is to correct what this command names and apply the change:

```bash
kubectl -n sales-tunnel describe pod <pod>
```

The team does this right away, because the old pods keep serving only until they restart.